Colors in Claude Code look rich in Diego's plain terminal but duller as soon as he works inside tmux.

This is deliberate. When `$TMUX` is set, Claude Code clamps output to 256 colors, because tmux does not pass truecolor escape sequences through unless configured to. Getting 24-bit color takes two steps. First he adds this line to `~/.tmux.conf`:

```
set -ga terminal-overrides ',*:Tc'
```

After that, he sets `CLAUDE_CODE_TMUX_TRUECOLOR` to any non-empty value:

```bash
export CLAUDE_CODE_TMUX_TRUECOLOR=1
claude
```

Reversing the choice has a trap. Unlike most on/off variables, this one still allows truecolor when it is set to `0` or `false`. To return to the 256-color clamp, Diego must unset the variable entirely.